Print shops that join a greeting-card verse service usually press "Generate" some time after registering. The button's handler currently does two things back to back: it registers the shop with Anthropic, then immediately calls Claude Models on Google Cloud (Google managed) with the new ID.

The registration creates a user profile, the record whose ID attributes requests to an end customer. For this platform the profile is created in an organization elsewhere, usually on the Claude API, and a new profile can take a minute or more to reach Claude Models on Google Cloud (Google managed). Creating it an instant before the first request leaves no time for that.

Move the creation into the sign-up step and store the ID with the shop's account. The "Generate" handler then only reads the stored ID and sends it in the `anthropic-user-profile-id` header.